# Briefing: what to do with consensus peaks from nf-core/atacseq

**Subject.** The nf-core/atacseq reference in Anthropic's bio-research plugin (repository anthropics/knowledge-work-plugins) names four key outputs of version 2.1.2 and shows two downstream analyses. Both analyses read the same output, `consensus_peaks.bed`.

**The file.** Consensus peaks are peaks merged across replicates. The pipeline writes them to `consensus_peaks.bed` in `macs2/narrowPeak/consensus/`. The folder above it, `macs2/narrowPeak/`, contains the `*.narrowPeak` files, which are MACS2 peak calls in BED format. The other two key outputs are `*.mLb.mkD.sorted.bam`, the filtered and deduplicated alignments in `bwa/mergedLibrary/`, and `*.bigWig`, the genome browser coverage tracks in `bwa/mergedLibrary/bigwig/`.

**The setting behind it.** The parameter `--min_reps_consensus` is the minimum number of replicates for consensus peaks, and its default is 1.

**Annotation in R.** The plugin's reference loads two libraries, imports the consensus file and annotates the peaks:

```r
library(ChIPseeker)
library(GenomicRanges)
peaks <- import("consensus_peaks.bed")
peakAnno <- annotatePeak(peaks, TxDb = TxDb.Hsapiens.UCSC.hg38.knownGene)
```

The imported peaks are stored in `peaks`, and the result of `annotatePeak` is stored in `peakAnno`.

**Motif analysis on the command line.** A single command is given for motifs:

```bash
findMotifsGenome.pl consensus_peaks.bed hg38 motifs/ -size 200
```

Its arguments are the consensus file, `hg38`, the `motifs/` path and `-size 200`. Both examples name hg38, the R code inside `TxDb.Hsapiens.UCSC.hg38.knownGene` and the motif command as its second argument.